**I fixed the notebook's code cells. Anything left?**

*There's a demo `.ipynb` in the folder I'm upgrading to `anthropic` Python SDK 1.x. The SDK calls are updated, so I think it's done.*

Check the install cell. `%pip install` lines are updated along with the code strings, and a notebook whose first cell still pins a 0.x release is only half upgraded. For a version range, the 1.x requirement is `anthropic>=1,<2`.

Then confirm that the file still parses. An `.ipynb` file is JSON, your searches match inside its cell sources, and the edits go into those source strings, so the JSON must stay valid when you finish. You were right to include the demo: a notebook inside the upgrade's scope is edited like docs and README snippets there.